**Overriding a project that allows unsandboxed retries**

Suppose a repository's `.claude/settings.json` permits Claude to retry commands outside the Claude Code sandbox, and a developer wants that turned off. A `false` value wins over the project's `true` when it is set in managed settings, passed through `--settings`, or placed in `~/.claude/settings.json`. The user-settings route has a version condition: it works on v2.1.285 or later. The key to set is `sandbox.allowUnsandboxedCommands`, which Claude Code accepts in user, project, local, and managed files alike.